**I'm new to Anthropic's financial-services repo. When the Market Researcher's competitive-analysis skill lists acquisitions, what does that table look like?**

The template has six columns: Acquirer, Target, Date, Deal Value, Multiple and Rationale. It is defined in `references/schemas.md` of the competitive-analysis skill, part of the Market Researcher agent plugin in the GitHub repository anthropics/financial-services. Dates are written as MMM YYYY, deal values as $X.XB, and the Rationale column gives the strategic logic of the deal. The template, with its placeholder row, reads:

```
| Acquirer | Target | Date | Deal Value | Multiple | Rationale |
|---|---|---|---|---|---|
| Company A | Company B | MMM YYYY | $X.XB | X.Xx EV/Rev | [Strategic logic] |
```